At a solar-panel monitoring firm, every internal tool takes its credentials from a config file or a command-line option. An engineer adding the Access Transparency log check searches for the matching option in `axt-verify` and finds none.

There is none to find. `axt-verify`, Anthropic's open-source verifier for the transparency log (in beta, for customers eligible for Access Transparency), reads the Compliance Access Key from the `ANTHROPIC_COMPLIANCE_ACCESS_KEY` environment variable, never from a flag or a file. The job's wrapper has to export that variable before it starts the binary.

Installation needs Go 1.27 or newer on the machine doing the install:

```bash
go install github.com/anthropics/axt-verify/cmd/axt-verify@latest

export ANTHROPIC_COMPLIANCE_ACCESS_KEY="<your Compliance Access Key>"
```

With the binary installed and the variable set, the engineer can schedule the `run` command with the organization's `--org` and `--state` values.